Does the customer's workspace already handle requests? The answer decides how much a platform reviews before it turns on Enterprise Frontier Safeguards (EFS) in a linked workspace, which is a workspace tied to one customer's user profile. In every case, the platform checks what EFS changes once it is on. For a workspace with traffic, it also checks a second topic: when and where Access Transparency turns on.